The document review system of Nomura Research Institute (NRI), built with Claude in Amazon Bedrock, works from prompts that pair two inputs. One is a complex Japanese document containing specialized terminology, such as a financial document. The other is a checklist. According to Anthropic's case study on NRI, the purpose of these prompts is to identify issues in the document and suggest corrections.